Solving 317 of 370 repository tasks gives a score of 85.7% on Anthropic's internal agentic-coding benchmark. One single-model configuration reached that mark with one try at each task and its effort at the default level, `high`. The model was the released Claude Fable 5.1, as distinct from the pre-release snapshot used in the August 2026 runs.